**A closed tab and a lost page**

Last Friday a developer at a bike-rental company bought access to Claude for a maintenance-report assistant, then closed the browser. Today he can't find the page where he left off, and a colleague is asking how he bought it in the first place.

For the colleague, the subscription path for Claude Models on Google Cloud (Anthropic managed) is short. Open Google Cloud Marketplace, find the listing named **Claude Models on Google Cloud (Anthropic managed)**, click **Subscribe** and finish the purchase flow. Back on the listing, **Manage on Console** opens the Claude page in the Google Cloud console.

For his own return trip, he can go straight to that page:

```
https://console.cloud.google.com/agent-platform/claude-platform
```

There he selects his project first, and then selects **Anthropic managed**.